**Details that turn out to matter after they were summarized away**

Some context looks minor when an agent's conversation is condensed and proves critical further on. A summary that cuts too hard can discard exactly that kind of subtle material before anyone sees its value. Developers building long-running agents with Claude therefore have to weigh which content must survive against which content can go without harm. That decision between retaining and dropping is the trade-off in compaction, the strategy of replacing a long conversation with its summary.